After a weekend outage of the company's OpenTelemetry collector, Jonas finds twelve laptops with no word on their security sensor installs. His draft automation opens an "install failed" ticket for every silent machine, and he assumes any delayed data will turn up later.

Neither assumption fits how Claude Desktop delivers EDR (endpoint detection and response) install events, the records about a sensor install in Claude's virtual machine. A missing record proves nothing. Claude Desktop sends each batch once and drops it if the collector doesn't accept it, so batches not accepted during the outage aren't sent again. A record can also be lost when the app quits.

Jonas should mark silent laptops as "no report" rather than as failed or successful, and base failure tickets on `lam_vm_edr_extension_install_failed` records that actually arrived.